**Why a dotfiles edit prompts in Claude Code auto mode**

A write to a file in a dotfiles repository can prompt in `auto` mode despite a matching allow rule and despite the classifier normally deciding protected-path writes. This occurs when a user, project, or local settings file is a symbolic link pointing at that file. The prompt replaces classifier review in every mode that routes such writes to the classifier, unless the target's path is itself a settings-file path like `.claude/settings.json` in a different folder, in which case the classifier handles it. Claude Code lists the target of a symlinked settings file among its protected files.